`betas` is an optional list of strings on the `anthropic_beta_workspace` resource of the Anthropic Terraform provider (public beta). Its values are sent in the `anthropic-beta` header, in addition to the `betas` set on the provider itself.

```terraform
betas = ["efs-2026-10-01"]
```

A change to this list alone updates the resource in place. If the API stops accepting one of the values, correct the list and run `terraform apply -refresh=false`.